`thread.send()` takes one turn on a message thread (beta) in the Anthropic Python SDK, where a thread is a conversation kept on the server. Create the thread once with the model, `max_tokens` and system prompt, then pass a new message on every turn. For tool use, `thread.tool_runner()` runs the tool loop over the same thread.

```python
thread = client.beta.messages.thread(
    model="claude-sonnet-5-6",
    max_tokens=1024,
    system="You are a support agent for Acme.",
)

first = thread.send({"role": "user", "content": "My order #4821 hasn't arrived."})
second = thread.send({"role": "user", "content": "It's been two weeks."})
```